**My Zoom integration keeps failing on auth. Where do I look first, the API calls?**

Check the app configuration first. That is the guidance in `/setup-zoom-oauth`, the authentication skill in the partner-built Zoom plugin for Claude, available in Anthropic's knowledge-work-plugins repository. One of the common mistakes it lists is "Treating auth failures as API failures without checking app configuration first."

The warning is about order: when a Zoom auth failure appears, look at how the app is configured before concluding that the API is at fault. This situation is one the skill is built for. Its description names debugging auth failures as a reason to use it, and its scope includes auth debugging and environment assumptions.